An organization that keeps its code on a GitHub instance it hosts and manages itself, instead of on github.com, can still use Claude Code with those repositories. The feature that makes this possible is Claude Code's support for GitHub Enterprise Server, abbreviated GHES. The organization needs to be on a Team plan or an Enterprise plan, since those are the plans where GHES support is available.